**Q: I'm adapting the ACME Tickets example from anthropics/commerce-agents. How are its agents configured?**

Look in `api/agent_config.py` under `examples/entertainment/`, which holds the two agent configs, one for the storefront agent and one for the merchant portal agent. Four choices are specific to this ticketing example. Disclosures are turned on. Analysis is turned off. The `domain_rules` setting carries rules for venue naming and for account values. Finally, the fee lines and the face value of a ticket are listed in `protected_fields`. On the backend side, the example's merchant backend likewise keeps the fee lines fixed when a price moves.